**Q: About to require Bash sandboxing in Claude Code company-wide. What are my options for the Windows developers? We might use server-managed settings.**

On Windows, Bash sandboxing runs only in WSL2, and a policy with `sandbox.enabled` and `sandbox.failIfUnavailable` set to `true` makes Claude Code exit at startup on native Windows. Pick one of two approaches before you deploy:

1. **Move developers to WSL2.** They install Claude Code in WSL2, and you prepare that setup with the `bubblewrap` and `socat` packages.
2. **Skip Windows computers.** Deliver the policy through MDM or a `managed-settings.json` file to macOS and Linux computers only.

If you go with server-managed settings, choose the first option, because server-managed settings reach native Windows computers too.